**User asks for French from now on. Edit `system` or not?**

*Claude Messages API, Python, prompt caching enabled, long history.*

Not if you want to keep the cache. Editing the top-level system prompt invalidates the system cache and the messages cache after it. On a model that supports mid-conversation system messages, append a message with the `system` role and write the new instruction as its text:

```python
messages.append(
    {
        "role": "system",
        "content": "Reply in French for the rest of this conversation.",
    }
)
```

Here `messages` is the conversation list that you pass to `client.messages.create`. The original `system` value and `tools` stay as first sent, so the cached prefix still matches. Confirm support for your model first, because mid-conversation system messages are not available on Claude Sonnet 5.